**Claude Fable 5.2 and Claude Mythos 5.2: the announcement**

Claude Fable 5.2 and Claude Mythos 5.2 are two Anthropic models announced together in one claude.com changelog entry. Anthropic positions Fable 5.2 for "your hardest, longest-running technical work" and describes it as up to 30% faster than Claude Fable 5.1 and 20% cheaper. Mythos 5.2, announced alongside it, is for cyber and life sciences organizations in Anthropic's verification programs.